To be safe, Omar gave one command in his Claude Code plugin both a file to read and a short fallback text in the manifest. Validation now fails on that entry.

In the `commands` object map of `plugin.json`, where each key names a command, every entry must set exactly one of two fields. `source` is the path to the command's Markdown file, relative to the plugin root. `content` is inline Markdown for the command body, used instead of `source`. An entry that sets both, or neither, fails validation.

```json
{
  "commands": {
    "status": { "source": "./commands/status.md", "argumentHint": "[env]" },
    "about": { "content": "Explain what this plugin provides." }
  }
}
```

This map passes the rule: `status` comes from a file and `about` is written inline. Omar has to delete one of his two fields.